**Q: Some of our users join embedded Zoom meetings on weak hardware. What can we trim?**

For constrained machines, the Zoom plugin in Anthropic's knowledge-work-plugins repository gives two recommendations in its reference "Web: Performance and CPU (Meeting SDK)": reduce unnecessary UI overlays, and avoid heavy background effects. This advice is one of the reference's practical checks for Zoom Meeting SDK web integrations, and it is tied specifically to constrained machines. The same reference mentions low-end laptops, thin clients and mobile browsers as target devices worth identifying when you first describe the integration.